Paulo supports a hotel group whose brands have separate Claude Enterprise organizations. Using an Admin API key with the `read:plugins` scope from one brand, he asks for a sister brand's Plugin collections and gets a 404, even though he copied the ID correctly.

The rule sits in the `organization_id` query parameter of List Plugin Marketplaces (`GET /v1/organizations/plugin_marketplaces`), part of the Plugins API. Only a `read:org_audit` or `read:compliance_org_data` key created for all of a parent organization's linked organizations can name a child organization there. Any other key, Paulo's included, may pass only its own organization's ID, and another organization returns a 404.

One more rule matters if he changes keys: a key with no organization of its own must always pass `organization_id`. The Plugins API covers Claude Enterprise organizations only, and not those with HIPAA readiness enabled.